**Administration tools in the Tines 3B connector**

The Tines 3B connector lets Claude administer a Tines 3B tenant by managing users, roles, and service accounts, as its Claude marketplace listing states. Claude does this with the permissions of the signed-in user. The connector's tools include:

```
create_role
delete_role
create_user_group
delete_user_group
deactivate_user
create_service_account
create_service_account_federation
delete_service_account_federation
delete_oidc_provider
```